Someone on a genealogy forum pasted two odd-looking lines from an article, and a hobbyist building a family-tree research agent on Claude Haiku 4.5 wonders whether to add them to his system prompt so the model knows how much room is left:

```xml
<budget:token_budget>200000</budget:token_budget>
<system_warning>Token usage: 35000/200000; 165000 remaining</system_warning>
```

He should leave them out. These are the tags of context awareness, the ability to track the remaining context window, and developers never send them. The Claude API injects them by itself: the first goes into the system prompt of every request and states the total window, and the second arrives after each tool call with the remaining capacity. There is no setting to switch on.

The injection happens only for Claude Haiku 4.5 and Claude Sonnet 4.5 (the latter retired on Anthropic-operated platforms). No other Claude model receives these tags.